**Three labels for a Claude Tag rule dashboard**

*Is `action` on a Claude Tag proxy rule event just a yes/no thing? I planned a green and a red badge.*

Plan for a third badge. In the Activity Feed, `ccr_agent_proxy_rule_created` and `ccr_agent_proxy_rule_updated` describe a Bundle's domain entry with an `action` of `allow`, `deny`, or `require_approval`. The first marks an allow entry, the second a block entry, and the third an entry that requires approval. A Python lookup covers all three:

```python
ACTION_LABELS = {
    "allow": "Allow entry",
    "deny": "Block entry",
    "require_approval": "Requires approval",
}
```

These events are recorded whether the change came from claude.ai or from the Claude Tag API, which is in beta for Claude Enterprise organizations only, as long as the Compliance API is on for your organization.